**Q: Say Rocket Money's Rowan tries to cancel a subscription and it doesn't go through. What happens then? Does anyone find out?**

A person gets involved. Chase Adams, Rocket Money's VP of AI Engineering, explained to Anthropic how the company handles agentic actions, the tasks its financial assistant Rowan carries out for users. Rocket Money uses Claude to classify whether an agent actually completed the work, for example whether a cancellation succeeded. If it didn't, the agent classifies why not. It then hands off to a human in the loop, who decides what happens next. Adams did not say which Claude model performs that completion check.